Tomasz maintains a sprawling logistics application with years of accumulated modules. He asked Claude Code to plan a new routing feature with `/feature-dev`, and the agents studying his code have been working for what feels like a long time. He suspects something is stuck.

The troubleshooting guide in the README of the Feature Development Plugin (feature-dev), one of Anthropic's plugins in claude-plugins-official, addresses this. It says slow code exploration or architecture agents are normal for large codebases. These are the `code-explorer` agents, which trace execution paths in Phase 2, and `code-architect`, which designs implementation blueprints in Phase 4. The guide notes that agents run in parallel when possible, and it argues that the thoroughness pays off in better understanding of the code. For a codebase the size of Tomasz's, the advice is to let the agents finish.